Claude Fable 5.2 and Claude Mythos 5.2 share one price on the Message Batches API, the Claude API's asynchronous bulk interface: $4 / MTok for input and $20 / MTok for output, where MTok means million tokens. Claude Fable 5.1, Claude Mythos 5.1, Claude Fable 5 and Claude Mythos 5 are priced higher in batches, at $5 / MTok for input and $25 / MTok for output. The Mythos models listed here have limited availability.